**Q: What are the steps for testing a Claude prompt properly? I keep hearing "run an eval" and I don't know what that involves.**

An eval, or prompt evaluation, measures how well a prompt works instead of judging it by eye. A typical prompt evaluation workflow for Claude has five steps:

1. Draft a prompt.
2. Create an eval dataset, meaning sample inputs like the ones the prompt will handle in production.
3. Feed the dataset through Claude by merging each input into the prompt and collecting the responses.
4. Feed the responses through a grader, which scores each answer.
5. Change the prompt and repeat.

The first pass produces a baseline score. Each later pass shows whether an edit to the prompt raised or lowered that score.